# Worked example: versioning a Go dashboard that streams Claude output

A developer is building a live dashboard in Go with the Anthropic Go SDK (anthropic-sdk-go). It streams responses from `claude-sonnet-5`, shows token figures and follows Claude Managed Agents sessions. The question is which 1.x release has everything the dashboard needs.

**The model.** `claude-sonnet-5` was added in 1.54.0 (2026-06-30), so the running answer begins at 1.54.0. Had the dashboard used `claude-opus-4-7`, it would have begun at 1.37.0 (2026-04-16), which also brought token budgets and `user_profiles`.

**Token figures.** The thinking-token-count beta, which puts estimated tokens in thinking block deltas during streaming, dates from 1.45.0 (2026-05-21). The `usage.output_tokens_details` field arrived in 1.46.0 (2026-05-28) with `claude-opus-4-8` and mid-conversation system blocks. The cache diagnostics beta is older still, from 1.43.0 (2026-05-13). All three fall below 1.54.0.

**System events.** The client gained `system.message` streaming events in 1.52.0 (2026-06-24), which leaves the answer unchanged.

**Managed Agents.** Event delta streaming came in 1.55.0, released on the same day as 1.54.0, along with agent overrides, reverse pagination, vault credential injection scoping, and agent and deployment webhook events. Threads delta streaming followed in 1.59.0 (2026-07-22) with model effort and initial session events. The answer rises to 1.59.0, which also includes the 1.57.0 change (2026-07-10) that gated session tool calls on `evaluated_permission`.

**Thinking display.** The developer wants the `updates` thinking display mode, a beta added in 1.67.0 (2026-08-26) next to Organization API endpoint support and missing `anthropic-beta` values.

**Result.** With the `updates` beta the dashboard needs 1.67.0. Without it, 1.59.0 is enough.